**We're only running a pilot. Can the privacy assessment wait until full launch, according to the privacy-legal plugin?**

Not if the pilot touches real user or employee data. Anthropic's claude-for-legal repository includes a use-case-triage skill in its privacy-legal plugin, and that skill says "just a pilot" does not skip triage. A pilot involving real user or employee data faces the same triggers as any other processing activity, and Claude is told to apply the same classification: PROCEED, PIA REQUIRED, DPIA MANDATORY or STOP. Where the result calls for a PIA (Privacy Impact Assessment), the skill's position is that the pilot should have one.